**Q: My SessionStart hook works when I open one repo in a Claude Code cloud session, but with two repos attached nothing gets installed. Bug?**

No, that is the expected behavior. A SessionStart hook is a command Claude Code runs when a session starts or resumes, and you can define one in a repository's `.claude/settings.json`. In an Anthropic-hosted cloud environment, a session with several repositories doesn't load hooks from any repository's `.claude/settings.json`, so yours never runs. For those sessions, move the installation into the environment's setup script, which you configure in the environment dialog at claude.ai/code and which runs before Claude Code launches. Self-hosted environments have their own rules about which repository's settings apply.